**Exact cutoff for oversized tool results?**

*What's the number, and is there a flag to turn it on? Claude Managed Agents, build logs that get very long.*

The cutoff is 100,000 characters, which is about 25,000 tokens, and there is nothing to switch on because it happens automatically. When a tool's output exceeds that size, Claude Managed Agents writes it to a file in the sandbox. The model gets a truncated preview along with the file path, and it can read the full content from that file.

For your build logs, a 150,000-character result from `bash` would reach the model as a preview plus a path, while the complete log sits in the sandbox file. This applies to the Claude Managed Agents beta, header `managed-agents-2026-04-01`.